`items.tools.mcp_toolset.default_config.permission_policy` belongs to the `anthropic_beta_agents` data source in the Anthropic Terraform provider, which is public beta software. It is the permission policy for tool execution inside `default_config`, the resolved default configuration for all tools from an MCP server. The object has three read-only nested attributes: `always_allow`, `always_ask` and `auto`. Each has the type Attributes, and the schema lists no fields inside any of them.

```
items.tools.mcp_toolset.default_config.permission_policy
  always_allow  (Attributes)
  always_ask    (Attributes)
  auto          (Attributes)
```